Hundreds of tool definitions can pile up once an agent is wired to a few MCP servers, and the Claude API treats each attached definition as input turn after turn. Most agents lean on a small number of those tools. Keep the 3 to 5 that see the most use loaded, so that Claude reaches them without searching first. The remaining tools should be marked `defer_loading` and placed behind tool search, which brings in their definitions on demand.